Before merging, the developer of a garden planning app deletes files by hand: quick checks that her Claude Fable 5.1 coding agent wrote while confirming a frost-date calculation and then committed as tests. She wants the checking to continue and the leftovers to stop.

Anthropic's suggested prompt for Claude Fable 5.1 separates verifying from committing:

```text
Verify your work however you like; scratch scripts and quick checks need not be kept. Commit tests only where the task asks for them or this repository already keeps tests for this kind of change, sized like the neighboring test files — roughly one focused test per stated behavior — and don't turn scratch checks into additional permanent test files.
```

Tests may be committed under two conditions: the task requested them, or the repository already tests that kind of change. Their size should match the test files beside them, about one focused test for each stated behavior. Scratch scripts remain allowed as a working tool but do not join the permanent suite.